The `input_tokens` field is the number to read after calling `client.messages.countTokens` in the TypeScript SDK for the Claude API (`@anthropic-ai/sdk`). It reports how many input tokens the described request would consume, and you get it without sending that request for Claude to answer.

```typescript
import Anthropic from "@anthropic-ai/sdk";

const client = new Anthropic();

const countResponse = await client.messages.countTokens({
  model: "claude-opus-5-6",
  messages: [{ role: "user", content: "How do I read a JSON file?" }],
  system: "You are a helpful coding assistant.",
});

console.log(countResponse.input_tokens);
```

Here the count is for a request aimed at `claude-opus-5-6`.